A data analyst notices that her auto-approve plugin settles ordinary prompts on her laptop but not in a cloud session, although her organization has set no permission policy. Claude Code's sec-default mod explains the difference. The plain prompt, an ask that names nothing and that no host answers, holds over a person's plugin's allow where managed settings set permission policy, and it holds in five further situations:

- in a cloud session
- in a session its starter holds to auto
- where the host restricts personal config
- where `--settings` set `permissions.disableBypassPermissionsMode`
- where a read fails

Her cloud session is the first of these, so the prompt stands there. Elsewhere, as on her laptop, the plugin's allow settles the prompt, and no notice appears.